**Console walkthrough: exploring a live Claude Managed Agents session from irb**

Suppose a session on Claude Managed Agents (beta) is open, and you want to look around with the Ruby SDK. In irb, `client` is an `Anthropic::Client`, `session` is the open session, and `file` is a file uploaded earlier.

Begin with the session's events. Polling is a list call, and `auto_paging_each` follows the pagination so that the block receives every event in turn:

```ruby
client.beta.sessions.events.list(session.id).auto_paging_each do |event|
  puts "#{event.type}: #{event.id}"
end
```

Next, look at the resources, meaning the items attached to the session. They have their own namespace, `client.beta.sessions.resources`, with `add`, `list` and `delete`.

```ruby
listed = client.beta.sessions.resources.list(session.id)
listed.data.each do |entry|
  next if entry.type == :memory_store
  puts "#{entry.id} #{entry.type}"
end
```

The `next` line matters. A memory store entry comes without an `id`, so the loop tests the type first, and the test uses the Symbol `:memory_store`.

Now give the session one more file:

```ruby
resource = client.beta.sessions.resources.add(session.id, type: "file", file_id: file.id)
puts resource.id # "sesrsc_01ABC..."
```

The printed value is a new identifier for the attachment itself. To undo the step, pass it as the first argument and name the session with a keyword:

```ruby
client.beta.sessions.resources.delete(resource.id, session_id: session.id)
```

Notice how the argument order shifts. `add` and `list` take the session ID in first position, whereas `delete` puts the resource ID there and receives the session as `session_id:`.